Tenant-aware token storage and per-module webhooks define the ISV orchestration layer that is named as one use of Zoom Rivet, the JavaScript and TypeScript server framework. A backend for Video SDK telemetry is another, drawing on the event stream and API surfaces of the `videosdk` module. The two scenarios are listed in the `rivet-sdk` skill, which belongs to the partner-built Zoom plugin in anthropics/knowledge-work-plugins.